An IT administrator supporting a regional law firm gets three requests in one week. The librarians want Claude to reach their research service, the paralegals want it linked to the firm's file store, and the transactional group wants it tied to their agreement software. He would like a single spot to look for all three. Anthropic's Claude for legal teams page, under the heading "Connect Claude to your legal ecosystem," says that plugins for legal research, document management, and contract tools can be browsed in one place. Each request falls into one of those categories, so he can browse for all three together. A legal plugin, in Anthropic's definition, combines tools, skills, and integrations to tune Claude to an industry.